Suppose an agent in Claude Managed Agents has saved a report under `/mnt/session/outputs/` and your Python code needs to find it afterward. Files written to that directory during a session can be looked up by the session's ID. Call `client.beta.files.list` with `scope_id=session.id` and `betas=["managed-agents-2026-04-01"]`, then read the entries from `.data`.

```python
result = client.beta.files.list(scope_id=session.id, betas=["managed-agents-2026-04-01"])
entries = result.data
```